A text adventure game keeps a long, cached system prompt describing its world. When the player enters combat, the developer rewrites that prompt to add battle rules, and the caching benefit vanishes.

Prompt caching in the Claude API is a prefix match: any byte changed in the prefix invalidates everything after it. Editing the top-level `system` parameter is such a change. For operator instructions that arrive partway through, such as mode switches or injected state, the fit is a mid-conversation system message, an entry with role `system` appended to `messages`. In the Anthropic Python SDK, with `messages` ending in the player's user message:

```python
messages.append({"role": "system", "content": "Combat mode: describe one action per turn."})
```

The cached prefix is preserved, and the instruction carries operator authority, meaning it comes from the game's builder. Only models that support the feature accept it; others return a 400 error.